An API error, a rate limit problem, and a question about a model share one trait: each concerns Claude rather than the customer's Google Cloud account. On Claude Models on Google Cloud (Anthropic managed), where Anthropic runs the Claude API and requests arrive through a Google Cloud project, all three go to Anthropic Support. Calling Claude by way of Google Cloud doesn't make Google Cloud Support the owner of these topics, since it deals with account, access, and billing.